**Q: `ZoomMtg.init()`: which option is mandatory?**

A: `leaveUrl`. It is a string holding the URL to redirect to after leaving the meeting, and it is the one option that the Zoom plugin's zoom-meeting-sdk-web skill (in Anthropic's knowledge-work-plugins repository) marks as required among the key options of `ZoomMtg.init()`. That method sets up Client View, the full-page form of the Zoom Meeting SDK for Web. Client View has a callback-style API, so `init()` also takes a `success` function and an `error` function:

```javascript
ZoomMtg.init({
  leaveUrl: 'https://yoursite.com/meeting-ended',
  success: () => {
    // call ZoomMtg.join() here
  },
  error: (err) => {
    console.error('Init error:', err);
  }
});
```

The skill's quick start places the `ZoomMtg.join()` call inside `success`.